The side taking a deposition wants to hear how a witness explains a harmful fact on its own terms, and before that witness has been prepped for trial. An outline can pursue this with the same structure used for good facts: a stated goal, a document list and a question sequence. That is the design of the bad-fact section, numbered III, in the template of Anthropic's `/deposition-prep` skill (litigation-legal plugin, claude-for-legal repository).